Wait briefly, list your Bundles, and only then resend: that is the procedure when one particular Claude Tag API request ends in a timeout or a `5xx` error. The listing step matters because a repeat adds a second Bundle, and an `Idempotency-Key` is accepted nowhere in this beta API for Claude Enterprise organizations. Other changes can be repeated safely without that step. The one request that needs it is the request to create a Bundle.